**Can I remove the no-data cutoff for one streaming Claude request and leave my other Python calls alone?**

Yes, by setting it on that request. In the Anthropic Python SDK, a stream that has started fails by default after 5 minutes with no data. Pass `timeout` to `with_options()` for the streaming request to change the limit, and use `None` for no limit at all:

```python
with client.with_options(timeout=None).messages.stream(
    max_tokens=1024,
    messages=[{"role": "user", "content": "Hello, Claude"}],
    model="claude-opus-5-6",
) as stream:
    print(stream.request_id)
```

The client constructor is the wrong place for your goal. A `timeout` set on the client also changes the limit for non-streaming requests, whose default is 10 minutes, so it would reach the calls you want to leave untouched.